**Q: So is Kepler Finance the whole plan for Kepler? I assumed they were a one-product company.**

That isn't what the CEO says. Vinoo Ganesh, who founded Kepler in 2025 with CTO John McRaven, described the company's plans in Anthropic's April 30, 2026 article on how Kepler builds with Claude. "Kepler Finance is our first product," he said. "It won't be the last." Kepler Finance is a research platform that lets financial analysts ask questions in plain English and get verifiable answers. The same article describes Kepler's platform as domain-agnostic by design and says the team chose finance as a deliberate starting point because it is one of the most demanding environments for AI.